**My Managed Agents workflow sits forever on a tool set to `always_ask`. My loop handles `allow` custom tool calls. Can I just auto-approve everything else to unstick it?**

Don't approve everything, because that turns `always_ask` into always allow. The stall has a specific cause in Claude Managed Agents (beta): a call that pauses for confirmation waits indefinitely until your client answers, and a loop that handles only `allow` calls never does. Calls pause under `always_ask`, and under `auto` when there is no determination.

Add a branch that answers every event whose `evaluated_permission` is `ask`, across all three event types: `agent.tool_use`, `agent.mcp_tool_use` and `agent.custom_tool_use`. When the client runs unattended, with nobody available to confirm, that branch should deny the call.